The setup flow of the Sentry triage Managed Agents quickstart (`managed-agents/sentry` in anthropics/claude-quickstarts) is four commands, run in this order:

```
uv sync
./agents/setup.sh --org <slug> --project <slug>
uv run python deploy.py
uv run python run_now.py
```

The slugs name the Sentry organization and project. While `setup.sh` runs, the user approves access in the browser. On Sentry's screen, only **Inspect Issues & Events** and **Seer** should stay checked.